To group Claude Code tool calls by the permission mode that applied when each was checked, read `permission_mode` on the OpenTelemetry `tool_decision` event (available in v2.1.301 or later). To see the moments when the mode switched, a separate event exists. A user pressing `Shift+Tab`, a plan approved in the terminal, the SDK calling `setPermissionMode()`, or a session leaving auto mode because it has become unavailable is logged as `claude_code.permission_mode_changed`. That event covers only some mode changes.